`/v1/user_profiles` is the Claude API path for registering end customers. It is meant for code that serves such customers, for example a platform, a gateway, or resold API access. Each customer is registered a single time, and that customer's requests are then attributed to its profile. As a result, a safety enforcement action can apply to the one customer instead of the entire organization. A request that carries no profile is attributed to no customer.